**Keeping existing Azure tags while preparing a key for Claude CMEK**

Tags already set on the current version of an Azure Key Vault key are lost if you supply only the organization tag while readying that key as a customer-managed encryption key (CMEK) for Claude Platform or Claude Enterprise. To preserve one, such as an example `env=prod`, repeat it in `name=value` form:

```bash
az keyvault key set-attributes \
  --vault-name <your-vault-name> \
  --name <your-key-name> \
  --ops wrapKey unwrapKey \
  --tags anthropic-org-<ORGANIZATION_UUID>=true env=prod
```

The repetition is needed because `az keyvault key set-attributes` overwrites that version's tags with whatever `--tags` contains.